**Can setup continue while the first scan is still running?**

Yes, by switching to a different plugin version, as long as the switch is not a re-upload of identical files. A scan at `processing` does not tie a Plugins API release pipeline's setup to that version. The replacement becomes the version you want served and needs its own pass through the step **Check the scan of the version you want served**. Uploads stop, and support takes over, when a newly uploaded version repeats the earlier result and no further edits to the files are possible.